Before building anything, Sofia, a solo founder, wants to produce one sign-up link for a test customer straight from her terminal and see what comes back.

The Claude API's beta Create Action URL endpoint does this: it creates a link that sends a user profile's end customer to the Verification Portal. Sofia sets `USER_PROFILE_ID` to the profile's ID (`uprof_...`) and `ANTHROPIC_API_KEY` to her key, then runs:

```bash
curl https://api.anthropic.com/v1/user_profiles/$USER_PROFILE_ID/action_urls \
    -H 'Content-Type: application/json' \
    -H 'anthropic-version: 2026-10-21' \
    -H "Authorization: Bearer $ANTHROPIC_API_KEY" \
    -d '{"action": {"type": "enroll_end_user"}}'
```

The `enroll_end_user` action means that the end user whom the profile represents enrolls in a program. The key travels as a bearer token in the `Authorization` header. A 200 reply contains `url`, `expires_at` and `type`, and `url` is the link for the customer.